**How to layer security hooks the way `enterprise-devops` does**

Security-critical infrastructure is one of six situations for which the plugin-structure skill's advanced example recommends its enterprise pattern. The others are large-scale enterprise deployments, multiple environment management, complex CI/CD workflows, integrated monitoring requirements and team collaboration needs. The skill belongs to the plugin-dev plugin in Anthropic's claude-plugins-official repository, and its example is a fictional Claude Code plugin called `enterprise-devops`. To follow its approach to security automation:

1. **Decide on the layers.** The example spreads security over several hooks, the actions attached to events: secret scanning before writes, permission validation on session start, and configuration auditing on completion.

2. **Create `hooks/hooks.json` with event names as keys.** The example uses `PreToolUse`, `PostToolUse`, `Stop` and `SessionStart`. Give each event an array of entries, and give each entry a `matcher` and a `hooks` array.

3. **Pick a matcher per entry.** The matcher is the pattern an entry applies to. Write `"Bash"` for one tool, `"Write|Edit"` for either of two tools, and the catch-all `".*"` for `Stop` and `SessionStart`, as the example does.

4. **Add the secret scan.** Place a command hook under `PreToolUse` so that the scan comes before file writes:

```json
{
  "matcher": "Write|Edit",
  "hooks": [
    {
      "type": "command",
      "command": "bash ${CLAUDE_PLUGIN_ROOT}/hooks/scripts/security/scan-secrets.sh",
      "timeout": 30
    }
  ]
}
```

5. **Fill in the start and the end.** The example runs `validate-permissions.sh` under `SessionStart` and `check-config.sh` under `Stop`, using entries of the same shape.